**Where in a Managed Agents session on Bedrock can I see which model the agent uses? Is it just a string?**

It is an object, found at `agent.model`. In the example response of the beta Get Session (Amazon Bedrock) endpoint, it looks like this:

```json
"model": {
  "id": "us.anthropic.claude-sonnet-5-5",
  "effort": {
    "type": "low"
  },
  "inference_geo": "inference_geo",
  "speed": "standard"
}
```

The model identifier is in `id`, which the example sets to `us.anthropic.claude-sonnet-5-5`. Beside it are three more fields. `effort` is itself a nested object, here `{"type": "low"}`, so read `effort.type` to get the level. `speed` is `standard` in the example, and `inference_geo` is also present, with its own name as the sample value.